A research nurse plans to phone participants between clinic appointments and asks whether those calls belong in the trial's visit table, since nobody comes in. According to the NIH/FDA clinical trial protocol template, an asset of the clinical-trial-protocol skill in Anthropic's `anthropics/healthcare` repository, they do.

Section 1.3, the Schedule of Activities (SoA), must capture the procedures that will be accomplished at each study visit and all contact with study participants. Telephone contacts are the example that the template gives. The requirement also covers any tests used for:

- eligibility
- participant randomization or stratification
- decisions on discontinuing the study intervention

Following this, the nurse enters each planned call in the SoA alongside the clinic visits. She also checks that a lab test used only to decide whether a participant stops the study drug is listed there.